An insurance-quote chatbot on Claude Opus 5.6 already inserts system-role instructions partway through conversations. The team now wants certain instructions to last for a single reply, and asks whether that needs another model or a platform move.

It needs neither. Turn-scoped system messages, which reach the model for one turn and then cost no tokens, run on the same models and platforms as other mid-conversation system messages in the Messages API. Those platforms include the Claude API, Amazon Bedrock, Claude Platform on AWS, Claude Models on Google Cloud and Microsoft Foundry. On Amazon Bedrock's bedrock-runtime, access is through InvokeModel only, not Converse.

The difference is release status. Ordinary mid-conversation system messages are stable, while turn-scoped ones are in beta and require the beta header `mid-conversation-system-clear-at-2026-08-21`. With that header sent, the team sets `clear_at` to `"next_user_message"` on the system message.